Nothing fails visibly when an older Python or TypeScript Claude SDK tool runner (the beta helper that automates the tool-use loop) meets a paused server-side tool turn. It simply finishes, and the incomplete response is returned as though it were the last message. A project pinned below `anthropic` 1.1.0 or `@anthropic-ai/sdk` 0.121.0 that uses code execution or web search is exposed to this. There, handle the case in a manual loop that checks for `stop_reason: "pause_turn"` and resends; from those versions on, the runner resumes by itself.